**"Optional" and "additive" in MCP authorization extensions**

Optional and additive are two of the properties of MCP authorization extensions, which define extra authorization mechanisms for the Model Context Protocol. In the 2026-07-28 authorization specification, optional means that implementations can choose whether to adopt an extension. Additive means that an extension does not modify or break core protocol functionality. It brings new capabilities while preserving how the core protocol behaves.